Within or outside the household's own reference is the only framing allowed for risk, scenario, drift, allocation and concentration numbers in an advisor's meeting prep doc; calling them good or bad is excluded. Three references qualify: a tolerance stated in meeting notes already gathered in the run, the risk profile of the assigned model, and the IPS (investment policy statement) band. A household lacking all three still has its figure shown, alongside the words "no stated reference on file", with nothing made up. Anthropic's Claude for Financial Advisors plugin gives Claude this instruction in its pre-meeting skill.